**Question:** I've audited inpatient procedure coding for years and prefer to work one anatomical area at a time. Does Claude's ICD-10 connector support that, or only keyword lookups?

**Answer:** It supports reviewing by body system. With the ICD-10 connector in Claude, an auditor can ask, "Find all gastrointestinal resection procedures by body system. Are we coding to the appropriate specificity level?" The connector's `get_by_body_system` tool retrieves ICD-10-PCS procedure codes using the body system character, usually the second character of the code: "D" is Gastrointestinal and "0" is Central Nervous System. Gastrointestinal resection procedures share the prefix "0DT". The codes come from the 2026 ICD-10-PCS set, where each code has exactly 7 alphanumeric characters and documents an inpatient procedure.